**Can I send just the one Claude Code setting I'm changing for a group?**

I expected the per-group managed settings call to merge my change into what's stored. Also, is there a size cap?

**Answer:** It doesn't merge. In `POST /v1/organizations/claude_code/managed_settings/rbac_groups/{rbac_group_id}`, the `settings` body parameter is the entire document, a JSON object of Claude Code managed settings, and it replaces whatever document the RBAC Group had stored. Include everything you want the group to keep. The limit is 1 MiB. Size is measured on the compact JSON form, with non-ASCII characters written as Unicode escapes, so measure it that way instead of trusting your file's size. This applies to the Claude Code Managed Settings API, a beta available to Claude Enterprise organizations only.